# Comparing Three Damaging Failures in Prospect List Building

Anthropic's Small Business plugin, in the repository anthropics/knowledge-work-plugins, includes a skill called lead-finder that assembles prospect lists for owners. The skill's `gotchas.md` file describes "failure modes that produce a list nobody calls, or worse, one that damages the owner." Three of them differ in what they harm and in how the harm unfolds.

| Failure | What is harmed | How it unfolds |
|---|---|---|
| Fabricated email address | The owner's sending domain | Real customer email is hurt for months |
| Invented buying signal | The call, and trust in the list | The call ends immediately |
| CRM write without approval | The live customer database | Cleanup takes hours |

**Fabricated address.** The skill ranks this as its most damaging failure. Mail sent at volume to guessed addresses gets the domain flagged. The cause also stays hidden, because the owner will not link the trouble to a prospect list from six weeks ago.

**Invented signal.** A buying signal is the reason to call a prospect now, and the owner opens the conversation with it. An entry like "Likely expanding based on industry trends" is, in the skill's words, "a guess wearing the costume of a fact." When the signal proves wrong, the damage spreads beyond one call, as the owner stops trusting all the other rows.

**Unapproved CRM write.** A bulk import the owner did not want cannot be reversed with any undo button they can reach. The skill's remedy is procedural: Claude describes exactly which records will be created, names the tag, confirms that existing records stay unchanged, and holds until the owner says yes.